An NVIDIA OpenShell network rule covers the programs it lists and every program they start. The openshell-policy quickstart in anthropics/claude-quickstarts draws two rules from this for writing a ceiling, the signed limit on an agent's network access. Never list a shell or an interpreter unless the task is that program. And list only binaries under read-only paths, never `/workspace` or `/tmp`, because a binary there is whatever the agent puts there.